**I'm new to this. My manager wants a starting measurement of how visible our brand is across different AI assistants, and I'd like something I can stand behind. Which part of AI Visibility - Automations.app handles that?**

The skill for that job is ai-visibility-baseline, one of the 14 skills in the AI Visibility - Automations.app plugin in the Claude marketplace. According to the plugin's listing, it defines a defensible cross-assistant brand visibility baseline, meaning a starting reference for brand visibility that spans more than one AI assistant. The listing names two inputs for that baseline: sampled prompts and captured responses. The plugin is also described as instruction-only, with no built-in network client, telemetry or live integration.